The pilot is over. A product manager at a publishing house gave the copy editors a special arrangement for a company-owned add-on during a trial, and she now wants that arrangement gone without deleting the add-on.

Remove Plugin Installation Setting, part of the organization Plugins API, does that:

```
DELETE /v1/organizations/plugins/{plugin_id}/installation_settings/{target}
```

Installation settings state which members a Plugin is for. This call removes an organization-owned Plugin's own setting for one target, which is either the whole organization or one RBAC Group. She fills `{plugin_id}` with the Plugin's ID and `{target}` with the copy editors' RBAC Group.

The path matters. `DELETE /v1/organizations/plugins/{plugin_id}`, without the `installation_settings` part, is Delete Plugin, which permanently deletes the Plugin and every version it holds.